A newsletter company discovers that a template bug is making its drafting agent produce broken layouts. The agent runs on self-hosted Claude Managed Agents with many sessions open, and the on-call developer is about to stop them one by one while new jobs keep arriving.

Pausing the agent handles both problems together. Self-hosted Claude Managed Agents gained this ability on December 9, 2026. One request interrupts the agent's running sessions and refuses new work until you unpause the agent. The developer can pause, fix the template, and then unpause so that the agent accepts work again.

A pause is not a guaranteed full stop, because some work can continue during it. The developer should not assume that all activity ended with the request, and should check the drafts that appear after the pause before any of them go out.